Students in an online course often paste article links into their messages to a study helper. Aisha, who runs the course platform, wants to confirm that the helper is permitted to open those pasted links before she tells the class to rely on it.

The helper is a Managed Agents agent on Amazon Bedrock. Its settings can be read with the `anthropic_beta_bedrock_agent` data source in the Anthropic Terraform provider, which is public beta software. The attribute that settles Aisha's question is this one:

```
tools.agent_toolset_20260401.configs.web_fetch.url_sources.user_input
```

`user_input` is read-only and states whether URLs in the text of user messages may be fetched by the web_fetch tool. When nobody has set it, the value is null, and null allows those URLs. A null result therefore tells Aisha that links typed or pasted into a student's message may be fetched.